**Archived means kept forever, right? I moved a few chats and cloud sessions into a Claude Code project last week.**

Not in this case. After **Move to project**, the archived original is deleted automatically, 14 days after the move at the earliest. The thread that started from the copy stays in the project. Some originals aren't deleted automatically, including anything you moved before you first saw a 14-day notice in the move dialog.

For a claude.ai chat, you can't stop the 14-day deletion. For a cloud session, you can keep the original by unarchiving it within 14 days of the move. This applies on Pro, Max, Ultra, and Team plans with Projects (public beta), since Enterprise plans don't have **Move to project**.